# Case study: one developer, two computers and the cloud

Priya works with Claude Code 2.1.361 (January 6, 2027) on a desktop, on a laptop and on the web. Three changes in that release shape her day.

In the morning she starts a session on claude.ai that runs on her desktop through `claude remote-control`. She selects no mode, and the desktop's default is auto mode. The release changed sessions of this kind to use auto mode when both of those conditions hold, so hers does.

The desktop session trades messages with a session on her laptop. Earlier versions limited exchanges between sessions on different computers to 10 round trips. Version 2.1.361 replaced that with a limit of 30 days and added a choice of days in `/config`. Priya picks "Always deliver" for these messages, then moves to another folder with `/cd`. Her choice holds, because the release made "Always deliver" and "stop asking" stay in effect through a `/cd`, a switch to bypass mode, or a change to a folder's settings.

In the afternoon she uses Claude Code on the web, and Claude starts new cloud sessions from hers. Most such sessions were changed to take the same auto-compact window as the user's session: 400K on auto, down from 1M. When she wants a different window, she changes it with `/autocompact`.